**Changing settings for the rest of a message thread**

When a new field value should apply to every turn from now on, set it on the SDK helper for Claude API message threads (beta; later turns upload only new messages). Doing so sends nothing to the API. A Go program writes to the params, as in `thread.Params.MaxTokens = ...`. PHP passes an array to `$thread->update([...])`, Java passes a lambda to `thread.update(b -> ...)`, and C# uses `thread.Update(p => p with { ... })`. In Python, TypeScript and Ruby the method is `thread.update(...)`.